A developer looking for a beta header with "webhooks" in its name will not find one listed for Claude Managed Agents. The beta feature that delivers events such as `session.status_run_started` to an HTTPS endpoint uses the Managed Agents header itself. That required header is:

```
managed-agents-2026-04-01
```